**The support vendor's chat script on claude.ai**

The chat script of Anthropic's support vendor loads on claude.ai when a person opens the user menu. For members of an organization that manages Claude Desktop with the Enterprise Admin Console, this happens whether or not they go on to contact support. Through the script, the vendor receives details such as the person's name, email address, account ID, and role, along with the organizations that the person belongs to.